Marco leads a game studio's tooling group and runs several Claude Code helpers side by side, each in its own pane. He started with `claude --allowedTools TaskCreate`, and his own session keeps a checklist, yet the helper in the next pane doesn't.

That helper is a split-pane agent team teammate, which is a separate Claude Code process. It inherits the session's `--tools` list and deny rules, but not `--allowedTools`, so Marco's flag never reached it.

Marco can use `--tools` instead and name the task-tracking tools there, such as `TaskCreate`, `TaskGet`, `TaskUpdate` and `TaskList`. The teammate then has them on any model. Because `--tools` restricts the session's built-in tools to the ones it names, he lists the other built-in tools he uses as well. The inheritance also removes tools: a task-tracking tool missing from `--tools`, or named in a deny rule, is unavailable to the teammate.